**What is `block_binding`, and can I use it without opting in to anything?**

*I came across it as a field under `thinking` in the Claude Messages API and assumed it was generally available like `type`.*

It is a beta field, so you do have to opt in. `block_binding` belongs to the feature called preserved thinking, and a request that uses it needs the `thinking-binding-controls-2026-08-01` beta.

The field also depends on which thinking type you send. It can accompany `"adaptive"` (Claude determines whether and how much to think) or `"enabled"` (the deprecated extended thinking with a token budget). The remaining two types, `"disabled"` and `"between_tools"`, take no additional fields, so `block_binding` has no place in those requests.